**Q: I noticed that the ap-processor skill in Anthropic's small-business plugin lets small price differences slide but flags even one extra unit on a bill. I assume that's intentional?**

Yes, the skill calls the asymmetry deliberate. Under its defaults, which apply when the owner has no policy, any quantity overage is flagged, while a price variance is flagged only above 2% or USD 25 per line, whichever is larger. The skill gives its reasoning this way: "Being billed for more units than arrived is theft or error every time; a small price move is often just a market." On that view, an extra billed unit always signals something wrong, whereas a slightly higher price often has an ordinary explanation.